Limits on Resumable Messages cover both the resumption token and the requests that make up a turn. In this Claude API beta (header `resumption-2026-10-08`), a paused response can return a token in `stop_details.resumption`, and a later request resumes the turn. The limits address three subjects: the token's lifetime, the token's size, and which request fields can change. Platform conditions apply as well. On Amazon Bedrock the beta is not available in AWS GovCloud, and on `bedrock-runtime` it works through InvokeModel only, not Converse.